Tool call frames in Inference hooks (Claude Enterprise only) also cover calls that don't come straight from Claude's reply. Code that Claude runs in the code execution tool may call tools, and Anthropic reports those calls to the AI security server, the organization's verdict service, in frames of their own, sent before the calls run. Coverage has a gap: certain tool calls might be omitted from these frames. When every call in a response is of that omitted kind, Anthropic sends no tool call frame for the response.